# Worked example: triaging insurance claims with the Claude Batch API

An auto-insurance claims agent built on the Claude API investigates each claim with tools over several turns. That loop cannot move into the Batch API, the asynchronous queue that bills tokens at 50% off, because batched requests are single-shot and have no mid-batch tool loop. The step that comes before the loop does fit: a quick triage pass over every claim that decides which ones need the agent at all.

Converting a synchronous call in the Anthropic Python SDK is mostly repackaging. The keyword arguments of `client.messages.create` become the `params` object, and a `custom_id` names the request.

```python
prompt = f"Claim {c['id']}: {c['summary']}\n\n{TRIAGE_PROMPT}"

# Synchronous
r = client.messages.create(
    model=MODEL,
    max_tokens=1024,
    system=SYSTEM_PROMPT,
    messages=[{"role": "user", "content": prompt}],
)

# The same request inside a batch
batch = client.messages.batches.create(
    requests=[
        {
            "custom_id": c["id"],
            "params": {
                "model": MODEL,
                "max_tokens": 1024,
                "system": SYSTEM_PROMPT,
                "messages": [{"role": "user", "content": prompt}],
            },
        }
    ]
)
```

Here `c` is one claim, `MODEL` is the model string, and `TRIAGE_PROMPT` asks for two sentences at most on likely coverage, red flags and the next step. A real job lists one entry per claim.

The Claude Cookbook's cost optimization guide, published August 9, 2026, ran ten such requests each way:

| Path | Total cost of ten requests |
|---|---|
| Synchronous | $0.7379 |
| Batch API | $0.3653 |

Input token counts matched claim for claim. CLM-001, for example, used 11452 input tokens on both paths and cost $0.0723 synchronously and $0.0368 in the batch. Overall the batch was 50% cheaper.